A traceability file under SEP-2484 (created 2026-03-27) maps each normative requirement of a Model Context Protocol (MCP) SEP to a conformance check or a documented exclusion, and in doing so it makes gaps visible. SEP-2484 gives the example of a SEP with ten MUSTs and eight exclusions. That ratio has two possible readings. The SEP may be genuinely hard to test, in which case the linked tracking issues say why. Otherwise the test author stopped early, and the SEP's sponsor should push back.